Femi inherits an app registration at a construction company's identity provider. Its redirect address was written with the word "localhost" rather than the numeric loopback address, and he wants Claude Desktop's sign-in to match it without a change at the provider.

Claude Desktop on third-party (3P) has the `redirectHost` attribute in the `inferenceIdpOidc` object (since version 2.7032.0) for this. It is an enum with two values, `127.0.0.1` and `localhost`. The value `localhost` should be used only if the identity provider's registered redirect URI specifies it, which is Femi's case:

```json
{
  "inferenceIdpOidc": {
    "clientId": "<client-id>",
    "issuer": "https://<issuer>",
    "redirectHost": "localhost"
  }
}
```

If his provider also requires an exact port match, Femi sets `redirectPort`, and the registered URI takes the form `http://localhost:<port>/callback`.